**Reference: what the law-student study profile holds**

The law-student plugin in Anthropic's claude-for-legal repository keeps a study profile for each student. When the student runs `/law-student:customize` to change something in it, the skill has Claude display a "customizable map" of the profile in eight groups.

| Group | What it covers |
|---|---|
| Student profile | Name, school, year (1L/2L/3L/LLM), jurisdiction for the bar, enrolled clinics or journals |
| Current classes | Class name, professor, syllabus path, exam format (closed/open book, essay/MBE/mixed), cold-call style |
| Learning style | Socratic vs. summary, how much pushback the student wants, whether the plugin rewrites work or only critiques it structurally |
| Outline preferences | Outline format (IRAC/CREAC/case-briefing style), level of rule detail, whether to include policy discussion, saved outline templates |
| Bar prep | Which exam (UBE or state), subjects in rotation, weak-subject flagging, MBE vs. essay cadence |
| Seed materials | Casebook paths, prior outlines, graded essays, old exams, MBE sets, syllabi, papers |
| Study workflow | Session length, flashcard Leitner bucket schedule, exam forecast cadence, cold-call prep timing |
| Integrations | Status of document storage and of a flashcard app (if any), plus fallbacks |

MBE stands for Multistate Bar Examination and UBE for Uniform Bar Examination. IRAC and CREAC are formats for organizing legal analysis, and a Leitner schedule sorts flashcards into buckets for review.

Some topics are spread over more than one group. The bar jurisdiction is recorded under the student profile, while the choice of exam and the subjects in rotation sit under bar prep. A class's cold-call style belongs to current classes, but the timing of cold-call prep belongs to study workflow. A flashcard app's status appears under integrations, and the bucket schedule under study workflow.